A usage report may credit tokens to a service account that nobody in the organization created and that doesn't show up among its own service accounts, with `api_key_id` set to `null`. In Claude's beta Usage and Cost Analytics API, some Claude Managed Agents sessions produce exactly this pattern. Their token usage is attributed to a service account that Anthropic manages, identified by an ID beginning with `svac_`.